**Enabling marketplace auto-update for many Claude Code users at once**

Asking every user to switch on auto-update individually in `/plugin` is one route to keeping a hosted Claude Code plugin marketplace current. The other route goes through an admin, who can enable the unattended refresh for all the people covered by the organization's managed settings. A self-hosted marketplace has this background auto-update off by default. The admin changes that by finding the marketplace's entry under `extraKnownMarketplaces` in managed settings and adding `"autoUpdate": true` to it.